A board game marketplace catalogs seller listings with Claude Opus 4.8. One teammate wants to reword the hint on a field, and another wants to add a `playtime` property. They ask which edit will slow the next request.

```json
{
  "type": "object",
  "properties": {
    "players": { "type": "string", "description": "Player range, such as 2-4" }
  },
  "required": ["players"],
  "additionalProperties": false
}
```

Structured outputs on Claude Mythos Preview and models numbered 5.5 or lower compile a schema like this into a grammar and cache it for 24 hours from last use. Rewording the `description` of `players`, with nothing else touched, leaves that cached grammar valid. Adding `playtime` alters the schema's structure, which invalidates the cache, so the first request with the new schema carries extra latency while it compiles. The hint can be tuned freely, and structural edits are the ones to plan around.